The `engines` range, which states the Claude Code versions a plugin release supports, belongs in `plugin.json` when an author offers an earlier compatible release. It should not appear in the plugin's marketplace entry. If the entry carries a range, Claude Code applies it to any earlier release that sets none of its own, which can exclude the very users that release was kept for. Falling back to an earlier release requires Claude Code v2.1.323 or later.